**Taking inventory of Claude agents, skills and MCP servers**

Unsafe or unauthorized components among an organization's active AI coding agents, plugins, skills and MCP (Model Context Protocol) servers can be surfaced by checking the Claude Compliance API activity feed against a software supply chain risk model. Apiiro's integration does this. For an inventory of Claude users, agents, projects, skills, MCP servers and connectors, accompanied by audit reports, the Compliance API integration is aizome.